**Malformed or overly complex version ranges in Claude Code plugin dependencies**

A dependency range on a Claude Code plugin has to be valid semver, and Claude Code has to be able to intersect it with the other ranges it's combined with. When either condition fails, correct the bad range or shorten long chains of `||` alternatives. The errors that signal this problem are `... has version requirements too complex to intersect` and `has an invalid version requirement`.